On Windows, auto mode in Claude Code 2.1.232 kept halting for manual approval on ordinary Bash commands such as this one:

```
cd <dir> && <command> > file
```

That regression was fixed on August 14, 2026. The same update rolled back the 2.1.232 Bash permission changes for input redirections (`< file`) and for Cygwin-style symlinks on Windows, stating that a narrower form would return later. The release containing both the fix and the rollback was Claude Code 2.1.233.